Two labmates want a visual comparison of funding programs. One has tracked award amounts and due dates all year, and the other has only a general sense of his field, so he assumes he must build a data file first.

He does not have to. No context is strictly required for Claude to build a grant options chart in chat on Claude.ai. He can describe the landscape in words, and Claude can populate the chart from what it knows about the major programs. Those filled-in success rates are roughly right for major federal mechanisms and less certain for foundations that don't publish them.

His labmate should attach her spreadsheet of amounts, rough success rates and deadlines to the chat. That grounds the chart in her actual pipeline instead of Claude's general knowledge.